**Connector categories of the Data Analyst plugin**

The Data Analyst plugin in the anthropics/knowledge-work-plugins GitHub repository has four connector categories. Each has its own placeholder, a token that the plugin's files use to stand for whatever tool the user connects in that category:

- Data warehouse: `~~data warehouse`
- Notebook: `~~notebook`
- Product analytics: `~~product analytics`
- Project tracker: `~~project tracker`

In every case the placeholder is the category name in lowercase, preceded by two tildes.